**Q: I'm new to the Enterprise Search plugin. I assumed its digest would give me one block for chat, one for email, one for documents and so on. Is that how it's laid out?**

No. The digest skill in Anthropic's Enterprise Search plugin (repository anthropics/knowledge-work-plugins) instructs Claude to group activity by topic or project rather than by the tool it came from. Its stated reason is that "users care about what happened, not where it happened." In the skill's own example, a heading called Project Aurora gathers a concluded design review thread from chat, Sarah's updated spec from email, a document update from cloud storage and task movements from the project tracker. Each line still names its tool, so you keep the attribution.